**Sandboxing in Claude Code**

Sandboxing provides OS-level enforcement that restricts the filesystem and network access of shell commands. It applies to commands from the Bash, PowerShell and Monitor tools and to their child processes. It isn't a security boundary. Claude Code builds the final sandbox configuration by merging paths and domains from two places: the sandbox settings and the permission rules in settings.